**`github_repository` is filesystem-only**

`github_repository` is the resource type that mounts a repo into a Claude Managed Agents session, taking a URL and optionally `mount_path` and `checkout`. What it grants is filesystem access and nothing beyond that: the agent can work with the files in its sandbox. Creating a pull request is outside what the mount offers. If the job includes opening PRs, the agent config must also declare the GitHub MCP server, whose `create_pull_request` tool performs that step.